**Q: A teammate says file uploads and Skills are still beta-only in the Go SDK. We're on a version from July 2026. Is that right?**

That was true for your version, but it changed in August. Version 1.65.0 of the Anthropic Go SDK (anthropic-sdk-go), released 2026-08-19, made the Files API and the Skills API generally available. The same release added two toolsets, one for computer use and one for browser use. Version 1.66.0 shipped later that day with two additions for Claude Managed Agents: web search config and memory for self-hosted sandboxes. Upgrading to 1.65.0 gets you the generally available Files and Skills APIs and the toolsets, while the Managed Agents web search config and self-hosted sandbox memory need 1.66.0.